The quickdesign skill lists the situations in which Claude should suggest QuickDesign's MCP path, the remote server that needs no local binary. The cues are a user who is on claude.ai or in a browser, one who doesn't want to install anything or isn't on their dev machine, and one in Claude Desktop who wants to avoid config files, since Desktop's GUI connector uses the same OAuth flow. A user asking about brand research, cost lookup or generation without running a terminal is also pointed to MCP.